**I've trafficked ads for years, and I take it the creative skill in the Automations.app DV360 plugin is just a format checker?**

Formatting is only one part of it. The skill, `dv360-creative-qa`, comes with the Display & Video 360 Skills - Automations.app plugin in the Claude marketplace, and its listing names five things that it reviews in Google Display & Video 360 (DV360): creative formatting, preview, landing destinations, creative approval and inventory compatibility. Beyond how a creative is formatted, then, the review also takes in its preview, where it lands, its approval, and whether it is compatible with the inventory. It is one of 12 AI agent skills in the plugin.